**Q: I came across Montgomery County Food Bank on Claude's customer pages. Who are they, and how big is the operation?**

Montgomery County Food Bank supplies food across Montgomery County, Texas, and is a Claude for Nonprofits customer. According to the Claude customer case study about it, roughly 120,000 people in the county face food insecurity. In the 12 months before the case study, the food bank distributed over 12 million meals with a staff of 46 and more than 10,000 unique volunteers. Those meals reached people through three channels: partner agencies, mobile distributions and pantries. The case study lists the food bank's industry as Nonprofit and its location as North America.